While defining a typed request model for an automation tool, a backend engineer asks what can be sent when editing one of the encryption key records in his company's Claude organization, and which parts are mandatory.

Nothing in the body is mandatory. The Claude API's beta Update External Key endpoint, `POST /v1/organizations/external_keys/{external_key_id}`, edits an external key config (a CMEK record scoped to the organization) and takes three body parameters, each optional and each nullable:

- `display_name`: a human-friendly name of 1 to 255 characters.
- `geo`: the data residency geo, where only `"us"` is supported.
- `provider_config`: the KMS provider identity and auth coordinates.

His model should mark all three as optional and allow null. Omitted fields are left unchanged. Once a workspace references the config, `geo` and `provider_config` cannot be changed, and a Google Cloud key's provider and `key_name` can never be changed.